**Sample nudge text for the advisor tool**

The example nudge text for the Claude API's beta advisor tool has two sentences. The first tells the executor, the model carrying out the task, that it has not yet consulted its advisor model. The second makes the call conditional on a non-obvious design decision or an unexamined failure mode. In Python:

```python
NUDGE_TEXT = (
    "You have not consulted the advisor yet. If the task has a non-obvious "
    "design decision or a failure mode you haven't ruled out, call advisor "
    "now before committing to an approach."
)
```

It is sent as a user message, and Opus executors should not be given it.